`k12-lesson-plan-creation`, a skill in Anthropic's anthropics/k12-teacher-skills repository, treats student materials as conditional. Its output contract calls for them "only when students hold a printed page." A K-2 phonics lesson or an oral lesson may therefore have none at all. A lesson heavy in sources may have student materials and also a separate source packet. Whatever additional page the lesson needs, whether cards, a sorting mat or a template, ships with the package.